Whether attestation comments were read for an organization's security posture is reported by one field in the Claude Compliance API's response to `GET /v1/compliance/organizations/{organization_id}/security_posture`. A client may see `"available"`, `"not_enabled"` or `"not_permitted"` there, among other values. Because further values can be added later, any unrecognized one should be treated as `unavailable`. In the `SecurityPostureRetrieveResponse` object, this field is named `comments_status`.